**Testing a TypeScript session store adapter**

To verify that a TypeScript adapter for storing Claude Agent SDK transcripts meets the `SessionStore` contract, you supply two things from a test file: a factory that produces an empty instance of the adapter, and your test runner's own `test` function. The SDK must be at v0.3.345 or newer. Both values go to `runSessionStoreConformance`, exported by the `@anthropic-ai/claude-agent-sdk/testing` entry point:

```typescript
import { runSessionStoreConformance } from "@anthropic-ai/claude-agent-sdk/testing";

runSessionStoreConformance(
  () => new MyStore(), // returns an empty store (MyStore is your adapter)
  { test },            // provided by the test runner
);
```